After an acquisition, a customer-survey analysis company has ended up with more than one Anthropic organization. A developer is about to script customer sign-ups for no data retention and grabs whichever API key is nearest.

The choice matters. When end customers apply to Anthropic for zero data retention (ZDR), the organization that creates their user profiles and enrollment links must meet three conditions: it is on the Claude API, it is set to **Customer use** in the Verification Portal, and it is without HIPAA readiness. An organization that misses any one of them isn't suitable. In most cases the right one is the organization that already serves end customers, so the developer should check that one first. If the company has no organization that fits, its account team is the place to ask.